Endpoints grouped by resource, together with shared middleware and auth layers, make an API surface map. Goals broken into sub-tasks with dependency arrows and knowledge tags make a task decomposition. Services, databases, queues and caches form a system design; React hooks or Next.js data fetching layers illustrate framework learning; and modules, data flow and state management form a codebase architecture map. These five subjects are the example topics offered by the concept-map template in the playground skill of Anthropic's Playground plugin.